Eval scores can fluctuate because of the grader as well as the model, and this happens especially often when an LLM acts as the judge. Detecting it takes two or three grader runs on one fixed pair of prediction and expected answer, watching for a different verdict. Where the grader is nondeterministic by design, the variance it adds should be quantified and reported on its own. Claude performs this test as part of the grader design checks in `audit.md`, the checklist of the eval-audit-and-sweep skill from Anthropic's "Picking the Right Model" workshop.